**Q: Does the auth server refetch my MCP client's metadata URL on every authorization?**

Not necessarily. In the design recorded by SEP-991, the Model Context Protocol (MCP) proposal created 2025-07-07, the authorization server caches a fetched Client ID Metadata Document for future requests and respects HTTP cache headers when doing so. A Client ID Metadata Document is the JSON file hosted at the HTTPS URL that a client uses as its `client_id`. The proposal states caching as a SHOULD for servers and recommends a maximum of 24 hours. If you edit the document, a server may still hold a cached copy. SEP-991 is preserved as a historical record, so check the current MCP specification for authoritative caching requirements.